An audit log for a utility-bill downloader is supposed to record what Claude asked the browser to do at each step. The developer needs to know which fields of the response to read, and which to send back.

With the browser use tool (`browser_toolset_20260801`) or computer use tool (`computer_toolset_20260801`) on the Messages API, Claude calls a member tool through a `tool_use` block. Its `name` is the member name, such as `screenshot`. Its `toolset_name` is `browser` or `computer`. Its `input` holds that member's parameters and has no `action` field, so the operation is read from `name`.

In Python, treating the block as a dictionary:

```python
log(block["toolset_name"], block["name"], block["input"])
```

Here `log` is the application's own function. On the way back, only member results echo `toolset_name`; results for the application's other tools do not.